**Claude Code plugins can add more than commands, right? The demo plugin in claude-agent-sdk-python made me think so.**

Right. The demo plugin's Greet Command, in the Claude Agent SDK for Python repository, names four kinds of additions that plugins can bring to Claude Code: custom commands, agents, skills, and hooks. That list comes from the command's own instructions in `examples/plugins/demo-plugin/commands/greet.md`, which direct Claude to pass it on to whoever runs the command: "Tell them that plugins can be used to extend Claude Code with custom commands, agents, skills, and hooks."

The Greet Command is itself an instance of the first item on that list, since it is a custom command supplied by a plugin.